**Getting the output you expect from a skill**

To have Claude produce results in the shape you want, show it: put sample inputs and their matching outputs into the custom skill. Code is a later addition and belongs only where a particular step requires it, so a new skill does not have to begin with scripts. What it should begin with is Markdown instructions, written in the body of `SKILL.md`, the one file every skill requires.